A freelance developer maintains a monthly spending email for a small clinic-scheduling client. He asks for a whole month of Claude API costs, yet each response stops after seven days, and he has been making several calls to patch the month together.

Seven is the default. On the legacy Get Cost Report endpoint, `GET /v1/organizations/cost_report`, the optional `limit` query parameter sets the maximum number of time buckets in a response, and each bucket is one day. The default is 7, the minimum is 1 and the maximum is 31, enough for the longest month:

```bash
curl -G https://api.anthropic.com/v1/organizations/cost_report \
    -H 'anthropic-version: 2026-10-21' \
    -H "Authorization: Bearer $ANTHROPIC_API_KEY" \
    -d 'starting_at=2025-08-01T00:00:00Z' \
    -d 'limit=31'
```

If that page holds too much usage, the API returns `report_page_too_large`, and he should lower `limit` and page through. New integrations should use `GET /v1/organizations/analytics/cost`.